**Before and after: four habits that protect cached prefixes**

The habits below apply to async tools on the Claude Messages API, where a call can remain open across turns. A running result reports that the call is in progress, a late result is delivered later in the conversation, and the wait tool lets Claude wait for a call.

**Declaring the wait tool.**
*Before:* add it to `tools` once the first slow call appears.
*After:* include it on the first request. A later addition changes `tools` and invalidates the prompt cache. Adding or editing that entry can also fail the prefix check of preserved thinking.

**Reporting progress.**
*Before:* overwrite an earlier result with newer text.
*After:* send new results at the end of the conversation. Running and late results pass the prefix check as new content, while editing a result that precedes a response with a thinking block can fail it. The consequence of a failed check varies by model.

**Handling responses.**
*Before:* leave a response out of the history and assume that nothing is lost.
*After:* account for the cost. A late result sits at the end of `messages` and usually disturbs nothing cached, but after an omitted response, or an empty one, it can invalidate the cache from the previous result on.

**Clearing tool results.**
*Before:* run `clear_tool_uses_20250919` with only its default `input_tokens` trigger.
*After:* set `clear_at_least` as well. An async call's results can keep the prompt over the trigger, so every new ordinary result can push out an older one and invalidate the cache again. With `clear_at_least`, results are cleared in larger batches.